**Q: I'm worried a Claude-drafted design doc will just cheerlead for my idea and ignore that we tried something similar before. How do I word the prompt to prevent that?**

Two instructions address it. First, ask for prior art explicitly, with wording like "Look up prior art and architecture constraints." Claude then searches your wiki and past RFCs, and the doc cites what has been tried before. Second, require "two or three approaches with trade-offs." Forcing several options gets you a real trade-off table where you might otherwise get a sales pitch for the first idea. In Claude Cowork, support the lookup by connecting Confluence through the Atlassian Rovo connector and putting related past RFCs in the working folder.